Marta capped how much each analyst at her research agency can use Claude, and she finds out that someone hit the cap only when they message her. She wants an automatic notice.

In Claude Desktop 20.12914.0 or later on third-party (3P), the OpenTelemetry export reports this. When a user reaches the token limit that the administrator set, a `custom3p_token_limit_reached` event arrives at the collector on the `claude-desktop` stream, which carries the application's own events. The event holds the tokens counted, the limit, and the minutes until the limit resets, so Marta's alert can state how long the analyst must wait.

Her rule needs deduplication. A device can send the event again in the same window, for example after the app restarts, so the alert should count each user once rather than count events.